# Worked example: preparing a Hosted on Azure deployment of Claude for PHI

An organization that handles protected health information (PHI) plans to call Claude in Microsoft Foundry under the Hosted on Azure option. Its draft plan contains four assumptions, each corrected here.

**"We need Legacy ZDR first."** Legacy ZDR is Anthropic's legacy zero data retention arrangement. For PHI, the arrangement to use is HIPAA readiness, which doesn't need Legacy ZDR alongside it, so the team removes that step.

**"One Business Associate Agreement (BAA) is enough."** A deployment hosted on Azure needs two, one with Anthropic and one with Microsoft. The Azure subscription must also have the HIPAA configuration enabled. Once all three are in place, Claude in Microsoft Foundry counts as an eligible service for HIPAA readiness.

**"We can switch on the HIPAA configuration ourselves."** The team has to request it through its Anthropic account team. To see the requirements and which features are covered, it reads the HIPAA Implementation Guide at trust.anthropic.com/resources.

**"Developers can paste patient records into Claude Code."** HIPAA readiness doesn't extend to Claude Code through Microsoft Foundry, so the team bars PHI from those sessions. It also reviews Anthropic's other HIPAA readiness exclusions before sending any PHI.

For its review of data use terms, the team reads Anthropic's Commercial Terms of Service and Data Processing Addendum, along with Microsoft's terms for using Foundry. Had it negotiated an agreement with Anthropic that covers Foundry, it would consult that agreement in place of the two Anthropic documents.